Surtitles for an opera house are drafted by Claude, and the developer is porting the tool from the Claude API to a cloud provider. His shortlist holds Google Cloud and Microsoft. He wants his small report of views by Anthropic staff to keep working afterward.

That report reads Access Transparency events, and only one option on the shortlist produces them. Claude Models on Google Cloud (Anthropic managed) is covered: human access generates `anthropic_access` events within the Compliance API, which he would read with Google Cloud credentials.

Claude Models on Google Cloud (Google managed) has a similar name but is a partner-operated platform. It is not covered, and customers refer to that platform's transparency controls. On Microsoft Foundry, Access Transparency is not available. To keep the report, he needs the Anthropic managed offering.